CONNECTORS.md, a file of the Bio-Research plugin in Anthropic's anthropics/knowledge-work-plugins repository, calls plugins "tool-agnostic." By this it means that workflows are described through categories such as literature, clinical trials and chemical database, not through particular products. Specific MCP servers come pre-configured in the `.mcp.json` file, yet any MCP server belonging to the same category will work.